**Two outcomes compared: a HubSpot queue and a CSV file**

Anthropic's small-business plugin contains the canva-creator skill, whose HubSpot Campaign Staging Reference ends in one of two results depending on the user's plan. Users with HubSpot Marketing Hub Professional get posts staged inside HubSpot. Users without it get a scheduling CSV.

| | Staged in HubSpot | CSV fallback |
|---|---|---|
| When it applies | Social staging is available | The user lacks Marketing Hub Professional |
| What Claude produces | Posts with `status` set to `"SCHEDULED"`, never `"PUBLISHED"` | A file with the headers `Date,Time,Channel,Caption,ImageURL,Status` |
| Next step | Posts publish automatically | The user imports the file into Buffer, Later or another scheduler |

The HubSpot route includes a verification step. After every post is staged, Claude queries the scheduled queue for the campaign:

```
GET /marketing/v3/social/posts?status=SCHEDULED&campaignId=<campaign_id>
```

The results appear as a table with four columns: date, channel, the first 60 characters of the caption, and status. Claude also supplies the direct link to the campaign, `https://app.hubspot.com/content/{portalId}/social/campaigns/{campaign_id}`, and tells the user: "Posts are scheduled and will publish automatically. You can cancel or edit any post in HubSpot before the send time."

On the CSV route, the closing message is different: "I've prepared a scheduling CSV since your HubSpot plan doesn't include social staging. You can import this into Buffer or Later. [file path]"